Two people at a subscription fitness company report different churn rates for the same month. The finance controller suspects that one of them invented a formula, although the team settled on a definition long ago and built it into its reporting. He wants the figure worked out the way the team already does it.

The Analytics Agent plugin in the Claude marketplace takes this approach. When a user asks about their data, it looks for the calculation rule that the team already uses. It searches the team's dashboards, models and SQL files, which are files of database queries. Past queries are a further place to look, but Analytics Agent searches them only if the user agrees. If the controller agrees, the search covers all four places. If he declines, it covers the dashboards, models and SQL files.